**Q: For a progress bar, can I treat the `phases` list on a Managed Agents workflow run as a fixed sequence of steps?**

Only loosely. In Claude Managed Agents dynamic workflows (beta), `phases` on `workflow_run.created` lists the phases that the workflow declares, and it can be empty. Today it contains all of a run's phases, and they run one at a time in list order, each at most once. The API doesn't promise that behavior, though.

Build the UI so that it tolerates:

- several phases open at once,
- a started phase that isn't in the list,
- listed phases that never start, even when the run completes. No event is sent for those, so don't wait for every listed phase to report in.